**A week-old conversation in a garden-center design tool**

Designers at a garden center keep long-running sessions with a layout agent on self-hosted Claude Managed Agents, with sandboxes on Kubernetes. The operator has just turned on file copying, part of the preview Files API. A designer who returns to last week's session still gets no downloadable planting plan.

That is expected. A session that already has a sandbox doesn't get copying, so the designer has to start a new session to use it.

The operator has a recurring duty as well. Copying runs in an extra container whose image is `cma-filesync`, and sandbox pods can't start without that image. At each upgrade, it has to be built again from the new archive:

```bash
docker buildx build --platform "$PLATFORM" -f kubernetes/filesync/Dockerfile -t "$REGISTRY/cma-filesync:$TAG" --push .
```

`$REGISTRY`, `$TAG` and `$PLATFORM` are set as they are for the other images.